In a Git repository at a solar panel installer sits a set of files describing how Claude should be set up in each Slack channel. Every month an engineer pulls the live values and compares them to the files by eye, and he has started planning a full settings audit to automate the comparison.

The Claude Tag API (beta, for Claude Enterprise organizations only) has a separate workflow for his goal. To check channels against configuration that the organization keeps itself, the route is to sync settings from version control.

A settings audit fits other situations. He would run one to explain Claude's behavior in a single channel, to find where access to a sensitive system is attached, or to report Claude's configuration in every channel. If he later wants to know who changed a value, Claude Tag Activity Feed events answer that.